# Worked example: receiving Events webhooks in the MCP Inspector

A developer runs the MCP Inspector web client on a laptop and wants a remote MCP server to deliver Events webhooks to it. The receiver is a `POST /webhooks/events` route on the same listener as the UI. Its address defaults to `http://<bind host>:<CLIENT_PORT>/webhooks/events`, which with default settings is `http://127.0.0.1:6274/webhooks/events`. A remote server usually cannot reach the default address, so the developer starts a tunnel and gives its URL to the Inspector.

The first attempt has no effect:

```bash
MCP_WEBHOOK_PUBLIC_ADDRESS='https://tunnel.example.com?id=1' mcp-inspector
```

A value with a query string is ignored with a warning. The same happens to one that carries credentials or a fragment, or that is not an absolute `http(s)` URL.

The corrected launch reads:

```bash
MCP_WEBHOOK_PUBLIC_ADDRESS=https://tunnel.example.com \
MCP_LOG_FILE=./backend.jsonl \
MCP_AUTO_OPEN_ENABLED=false \
mcp-inspector
```

The receiver's public address becomes `https://tunnel.example.com/webhooks/events`, because the path is appended whenever the value does not already end in it. `MCP_LOG_FILE` makes the backend append its JSON-lines log to `backend.jsonl`, and `MCP_AUTO_OPEN_ENABLED=false` stops the browser from opening at launch. On a network that needs a proxy, the outbound connection to the MCP server follows `HTTPS_PROXY`, `HTTP_PROXY` and `NO_PROXY`.

When the tunnel URL changes, two other routes are open. The web-only flag `--webhook-public-address <url>` takes priority over the environment variable at launch. In a running Inspector, **Client Settings → Webhook receiver** changes the address, though only for the life of that process.